Delegating work to subagents, starting workflow runs, and consulting an advisor model are configured together for a Claude Managed Agents agent in the Anthropic Terraform provider. The matching settings are named `subagents`, `workflows`, and `advisor`. They sit one level down, inside an object keyed by the dated type name `multiagent_20261001`, which is the single key of the agent's `multiagent` argument. The example shows the nesting with `workflows` turned off:

```hcl
multiagent = {
  multiagent_20261001 = {
    workflows = { disabled = {} }
  }
}
```